**When the quickstart MCP server prints `failed to listen on 3000`**

A taken port is what produces `failed to listen on 3000` from the quickstart MCP server, the small JavaScript server that gives Claude a `roll_dice` tool. Its listen callback reports the reason and exits:

```js
const PORT = Number(process.env.PORT ?? 3000);
app.listen(PORT, '127.0.0.1', (err) => {
  if (err) { console.error(`failed to listen on ${PORT}: ${err.message}`); process.exit(1); }
  console.log(`quickstart-server listening on http://localhost:${PORT}/mcp`);
});
```

Shut down whichever program occupies port 3000 and retry. A healthy launch shows `quickstart-server listening on http://localhost:3000/mcp` and then occupies its terminal, which is why other commands belong in a second window. The launch command, issued inside `mcp-quickstart`, is `node server.mjs`.